**A Swift app and a model comparison script**

A Swift developer working in Apple's Foundation Models framework can have Claude appear there as a language model by adopting the Apple Foundation Models package. Someone with an evaluation script written against the OpenAI SDK can call the Claude API from it through OpenAI SDK compatibility, keeping in mind that this layer is intended for testing and comparing models.